# Decision Guide: Projects, Tools, Members or Groups in the Claude API

An administrator who uses the Claude API's beta Organization endpoints can choose a call by the unit that the task concerns.

**If the unit is a project,** two analytics endpoints apply. Get Project Usage is `GET /v1/organizations/analytics/projects`, and Get Chat Project Usage is `GET /v1/organizations/analytics/apps/chat/projects`. Each one returns activity per project for a given day and uses cursor-based pagination.

**If the unit is a connector,** call `GET /v1/organizations/analytics/connectors`. Get Connector Usage reports a given day's usage for each connector, again with cursor-based pagination.

**If the unit is a skill,** Get Skill Usage at `GET /v1/organizations/analytics/skills` works in the same way, with per-skill usage for a given day and cursor-based pagination.

**If the unit is a plugin,** use `GET /v1/organizations/analytics/plugins`. Get Plugin Usage covers installs as well as invocations for each plugin on a given day, and its results are paginated.

**If the unit is a member's spending,** the call is outside the analytics path. `GET /v1/organizations/spend_limits/effective` (List Effective Spend Limits) gives the effective spend limit of each member and the amount spent in the period to date.

**If the unit is a new group,** the task is a write. Create RBAC Group, at `POST /v1/organizations/rbac_groups`, adds a role-based access control group to the Claude Enterprise tenant. A group made through the API has source type `"direct"`, whereas groups provisioned by an identity provider have source type `"scim"`.